After masking his `gh` hosts file on Ubuntu, Rashid found that the tool could no longer parse its YAML inside Claude Code's sandbox. The file's whole content had turned into a single placeholder string.

That is what a `mask` entry in `sandbox.credentials.files` does when it has neither `extract` nor `decode`: Claude Code replaces the entire content with one sentinel. To hide just the secret, Rashid can add `extract`, a regular expression string with at least one capturing group. Only the text that group 1 captures in each match is masked, so the rest of the file stays parseable.

```json
{
  "path": "~/.config/gh/hosts.yml",
  "mode": "mask",
  "extract": "oauth_token:\\s*(\\S+)",
  "onExtractNoMatch": "deny",
  "injectHosts": ["api.github.com"]
}
```

This works on Linux and WSL2. On macOS with filesystem isolation on, the entry is applied as `deny` before `extract` runs.